A furniture retailer's developer wants to try Claude Fable 5.2 for writing catalog copy. The organization has a legacy zero data retention (Legacy ZDR) arrangement, and this model is a Covered Model, which requires 30-day data retention unless the organization qualifies otherwise. She plans to flip the setting on the workspace that is already there, the default one. Meanwhile, colleagues sign in to apps with their Claude Console accounts.

Some apps allow that sign-in without asking for a workspace, and those requests fall back to the default workspace. Turning on 30-day retention there retains them too, whichever model they go to.

To leave those requests unretained, she enables retention for a different workspace. At `platform.claude.com/data-controls/retention` she selects that workspace, chooses **Standard data retention**, clicks **Save** and accepts the terms. The other workspaces keep Legacy ZDR.